`navigate` receives its destination in an input called `url`, for example `{"url": "https://example.com/docs"}`. It is a member tool (an individual action) of Claude's browser use toolset, `browser_toolset_20260801`. After your application loads the page, the result reports the tab in a block of type `browser_state`:

```json
{
  "type": "browser_state",
  "tabs": [
    {
      "tab_id": "tab-1",
      "title": "Documentation",
      "url": "https://example.com/docs",
      "active": true
    }
  ]
}
```